**AI Fluency for Scientists: how long is each lesson, and is it mostly reading?**

Each lesson in Claude Academy's AI Fluency for Scientists course (beta) takes 2 to 7 minutes, and most of them are hands-on exercises that you do in Claude. Lesson 21, "Find out what you have to disclose", is one example. It runs 3 minutes, gives a short explanation of the AI rules set by journals, funders and institutions, and then has you put two prompts to Claude and check the answers against a journal's policy. The full course is 40 lessons and about 3 hours.